# How to set up Claude Desktop bootstrap sign-in with Microsoft Entra ID

These steps connect Claude Desktop to a bootstrap server (the HTTPS endpoint you host that returns each user's configuration) using PKCE sign-in against Microsoft Entra ID.

1. **Register the client.** Create a native or public application with a loopback redirect URI and no client secret. An existing registration for gateway single sign-on is identical, so reuse it if you have one.
2. **Set the Application ID URI.** Go to App registration → **Expose an API** → **Set** and accept the default `api://CLIENT_ID`. Without it, the `CLIENT_ID/.default` scope does not resolve.
3. **Switch to version 2 tokens.** New registrations issue v1-format access tokens. In the **Manifest**, set the accepted-token-version field to `2`; the portal labels it `accessTokenAcceptedVersion` or `api.requestedAccessTokenVersion`, depending on the view. If you can't change it, your server must accept both v1 and v2 forms.
4. **Pick the scope.** Claude Desktop sends the OAuth access token as the bearer, and `openid offline_access CLIENT_ID/.default` yields a token whose `aud` is your client ID. Keep `offline_access`, which provides the refresh token for silent renewal between launches. Do not write `api://CLIENT_ID/.default`: it passes the initial authorize, then fails on the refresh grant with `AADSTS90009` when client and resource are the same application.
5. **Fill in the card.** On an admin workstation with Claude Desktop installed, open the configuration window and find the **Bootstrap config URL** card in the **Source** section.

| Field | Value |
| - | - |
| Bootstrap config URL | `https://YOUR_BOOTSTRAP_HOST/user/bootstrap` |
| Bootstrap OIDC parameters → Client ID | `YOUR_CLIENT_ID` |
| Bootstrap OIDC parameters → Issuer URL | `https://login.microsoftonline.com/YOUR_TENANT_ID/v2.0` |
| Bootstrap OIDC parameters → Scopes | `openid offline_access YOUR_CLIENT_ID/.default` |
| Bootstrap OIDC parameters → Redirect port | leave empty |

The Redirect port stays empty for Entra; an Okta setup would set it.